Carrying work across sessions that each begin with a fresh context window calls for a record of progress, and here that record is kept in `feature_list.json` and in git commits. A 3-second delay separates one session from the next, which starts automatically. To stop for a while, the user presses `Ctrl+C` and later reissues the same command to resume. This is how session management works in the Autonomous Coding Agent Demo, a project in Anthropic's claude-quickstarts repository.